Dmitri, an associate advising a trade association, has found a place where a policy falls short of a rule. The policy belongs to someone else, so he wants suggested edits he can hand over. He is also worried about missing the window to respond to proposed rules.

In Anthropic's Claude for Legal repository, the regulatory-legal plugin has a command for each job. Running `/regulatory-legal:policy-redraft` produces a marked-up policy redraft that closes a gap. The redraft is a proposal for the policy owner's review, which fits Dmitri's position, since the owner still has to look at it.

For the deadlines, he runs `/regulatory-legal:comments`. This tracker reviews open NPRM (notice of proposed rulemaking) comment periods and deadlines. As with all output from these plugins, an attorney reviews the results and takes responsibility for what is sent.